While designing a greenhouse-monitoring agent in TypeScript, an engineer writes an emergency plan with one line: "If something goes wrong, remove the service account's role." She is using Managed Agents on Claude Models on Google Cloud (Anthropic managed), where it works through the platform's beta SDK client, `AnthropicGoogleCloud`.

That line wouldn't stop anything already under way. Access is checked when a session or a deployment is created, not while it runs. Removing `roles/claude.user` from the identity therefore leaves a running session running, and a deployment continues its scheduled runs without re-checking its creator's access.

The plan needs explicit stop steps: a `user.interrupt` event sent by itself for a session, and pausing or archiving for a deployment. Her design must also do without MCP tunnels, which aren't available on this platform.